`CMA_dreaming_with_a_dynamic_workflow.ipynb` is a Claude Managed Agents cookbook that builds a small working "dream." In this notebook, a dream means exporting an agent's finished sessions as transcripts and having a dynamic workflow distill them into a wiki-style memory store. Future sessions mount that store read-only. The whole process is set to run every night from cron.